An agent that declares the GitHub MCP server can be refused a session with status 400 when its Claude Managed Agents (beta) environment is `limited`. The failure happens when the MCP server's host is missing from `allowed_hosts` (Java, PHP: `allowedHosts`; C#, Go: `AllowedHosts`). To skip the host check for MCP servers, change the environment's networking so that one flag is `true`. Go names it `AllowMCPServers`, C# `AllowMcpServers`, PHP `allowMCPServers` and Java `allowMcpServers`; its base name is `allow_mcp_servers`.